**The /design command and the handoff to Claude Code**

`/design` is the command for starting design work from a Claude Code session:

```
/design
```

It covers the route that begins in code. For the opposite route, a finished design in Claude Design can be handed to Claude Code. Anthropic presented both in its June 17, 2026 beta update to Claude Design as ways of moving between design and code more easily.